**Credentials that allow self-confirmation**

Two kinds of credentials let a script confirm its own call in Claude Managed Agents (beta) with async tools, the feature in which the agent calls tools from scripts:

- A Developer API key or a Claude API access token.
- A self-hosted worker's AWS or Google Cloud credentials.

In both cases the risk arises when the script's calls can use the credential, because a script can act with any credential available to its calls. Don't give the agent a Developer API key or a Claude API access token.